The session for a community theater's rehearsal planner has been created in Claude Managed Agents, and the developer now needs a way to pass it information from a Python backend. Input reaches a session as events, sent with `POST /v1/sessions/{id}/events`. The Python SDK wraps that endpoint as `client.beta.sessions.events.send`, which takes the session ID and an `events` list. Every object in the list carries a `type` that says what kind of event it is.

```python
client.beta.sessions.events.send(
    session.id,
    events=[
        {
            "type": "system.message",
            "content": [
                {"type": "text", "text": "The main stage is unavailable on Thursdays."},
            ],
        },
    ],
)
```

This example uses `system.message`, which appends system-level context and needs a supporting primary model such as Claude Opus 4.8; Claude Sonnet 5 rejects it. The same call carries the other types, including `user.message` for the director's requests and `user.interrupt` for stopping a running agent.